Resuming a message and rerouting a refused one from inside the SDK don't mix. An integration may resume in two ways under Claude's Resumable Messages feature: by turning `resumption` on, or through the automatic resume of the SDK helpers. Neither works together with the middleware that hands refused Messages API requests to other models. That middleware, available in beta in the Claude SDKs, is called client-side fallback.